A department whose claude.ai project shows `"86400.000000"` owes $864.00 USD, because cost figures in these rows are decimal strings counted in cents. The right figure for a chargeback has discounts applied and credits not yet applied, so expect that it might differ from the invoice. In the Usage and Cost Analytics API's beta cost report by project and project tag, open to Claude Enterprise organizations, that figure is `amount`. Its neighbor `list_amount` is also written in cents.